One page or all of them: that is the decision behind every listing request to the Claude API from Rust. If a single page is enough, put `.await` on the `list()` call. If the program must see every page, let the beta `anthropic` SDK retrieve them by swapping `.await` for `.auto_pager()` and then looping on `try_next().await?`.